Cloning a repo and working in Git and pull requests proved harder for business users than anything about the AI itself when one company rolled out its agent fleet. The effort worked, and fast, but the CTO still considers it a real hurdle that tooling should ease. He also recommends skipping scheduled tasks and local routines, which his team built first mostly because the managed product was newly in beta. These lessons are Brandon Fuller's, from ABC Legal's deployment of Claude Managed Agents, reported by Anthropic in August 2026.